A Developer API key is the key that calls Claude from a Claude Console organization, the organization type for building with the Claude API. It can work in a single workspace or in several, where workspaces are the parts of the organization, such as one per team or environment. Management of the organization as a whole is handled by a different credential, the Console Admin API key.